**Can our dashboard count every `diagnostics: null` as "prompt unchanged"?**

*We log all our Claude API responses, and I'd love one clean metric for prompt stability.*

That would overcount, because in cache diagnostics `null` covers three separate situations:

1. The request left out the `diagnostics` object, so it never opted in.
2. The request sent `previous_message_id` as `null`, as a first turn does, so there was nothing to compare.
3. Nothing diverged before the last breakpoint (the last `cache_control` point in the prompt).

Only the third says anything about stability. Count a `null` only when the request carried a real response `id` in `diagnostics.previous_message_id`. Even then it describes request structure and not whether the cache hit, which `usage.cache_read_input_tokens` tells you.